**Q: My memory toggle in Claude Desktop is suddenly locked, it says "Your organization manages this setting.", and my notes list is empty! Did IT wipe everything Claude knew about me?**

No, your notes still exist. What you describe is how Claude Desktop on third-party (3P) looks after an administrator turns memory off for everyone by adding `mcp__memory` to `disabledBuiltinTools`, which works in version 19.9903.0 or later. In **Settings > Your Claude**, the **Use memory in sessions** toggle is then off and locked, with that line shown, and **Claude's memory** lists no notes.

The entry hides and disables memory without deleting it. The note files stay on your device, and Claude uses them again once your administrator removes the entry.